A support engineer at an online chess academy keeps hearing that calls look blurry or sound choppy, and he wants real numbers for a diagnostics panel.

The Zoom Video SDK for Web delivers them through two events that fire when statistics change. `video-statistic-data-change` passes `type: 'VIDEO_QOS_DATA'` and a `data` object with `encoding` (true for send, false for receive), `width`, `height`, `fps`, `bitrate`, `avg_loss`, `max_loss`, `jitter` and `rtt`. `audio-statistic-data-change` passes `type: 'AUDIO_QOS_DATA'`, and its `data` holds `encoding`, `bitrate`, `avg_loss`, `max_loss`, `jitter`, `rtt` and `sample_rate`. Only the video event has `width`, `height` and `fps`, and only the audio event has `sample_rate`.

```typescript
client.on('video-statistic-data-change', (payload) => {
  console.log(payload.data.encoding, payload.data.fps, payload.data.rtt);
});

client.on('audio-statistic-data-change', (payload) => {
  console.log(payload.data.sample_rate, payload.data.jitter);
});
```

Both payloads are documented in the partner-built Zoom plugin for Claude.